Why would a long stretch of agent work pass with no fresh totals on the stream? In Claude Managed Agents (beta), usage snapshots are tied to idle transitions instead of the clock. One is emitted when a thread pauses because the session's budget was reached, and one comes just ahead of the session going idle, whichever stop reason applies. A client should therefore handle `session.usage` as a transition-driven event and not wait for it on a schedule.